**Q: I assume publishing the plant dashboard counts as a write, so morning-plant-pulse has to get approval first. Correct?**

No. In the Claude for Manufacturing plugin, morning-plant-pulse does not treat publishing the Operations Command Center dashboard as an approval gate. The publish writes to the user's own artifact store, not to M365 or any system of record, and the page stays private until the user shares it. The `## Dashboards` line on the Open work page, where the dashboard's URL is stored, is written without a gate for the same reason. One condition applies there: the skill tells Claude never to say that page was saved unless `saved` returned ok in the same run.